`mcp_connection_failed_error` and `mcp_authentication_failed_error` are the error types that `session.error` events in Claude Managed Agents (beta, Claude API) use for MCP server problems. `mcp_connection_failed_error` means the connection to an MCP server failed. `mcp_authentication_failed_error` means authentication to an MCP server failed. Both include `mcp_server_name`, the name of the affected server, together with `message` and `retry_status`, the object that tells the client what to do next.